**Why does the upgrade want something called `age`?**

*Question:* A colleague's notes for upgrading self-hosted Claude Managed Agents say "install age" with no explanation. What is it for, does the version matter, and is anything else needed on my jump host?

*Answer:* `age` is an encryption tool (https://age-encryption.org), and the upgrade's backup commands use it. Version does matter: install 1.4.0 or later on the machine where you run the upgrade. That same machine needs the new release's archive, which comes as a `.tar.gz` file. Those two items apply to both Kubernetes and Docker Compose deployments. A Kubernetes deployment adds a third, `pg_dump`, which has to be the same major version as your database server (16 or later) and must be able to connect to the database.